**`allowedPolicyMembers` and `allowedPolicyMemberDomains` compared**

`constraints/iam.managed.allowedPolicyMembers` and `constraints/iam.allowedPolicyMemberDomains` are the two Google Cloud constraints to change when you allow accounts for customer-owned storage in Enterprise Frontier Safeguards (EFS, in beta). The first lists single accounts, so every required account goes into it. The second lists whole organizations only, so individual addresses can't be added there. Change whichever of them apply to the bucket's project, which may be both, and give the edit up to 15 minutes to take effect.